**`packages` is optional for remote-only servers**

The `packages` property of `server.json` is not needed when a Model Context Protocol server is published to the MCP Registry with only `remotes`, the array of remote endpoints. Because such a server has no `packages` entry, the Registry's package ownership verification does not apply to it. The MCP Registry is currently in preview, so breaking changes may occur before general availability.